**Subdirectory policy files in Claude Approvals**

A `.claude/approvals.yml` placed inside a directory gives that directory its own Claude Approvals rules beside the root policy file. An example is `services/billing/.claude/approvals.yml`. Patterns under `paths` in such a file start at its directory, so this pattern matches the files under `services/billing/api/`:

```yaml
paths: ["api/**"]
```

The file can also use the `locals`, which are named values for reuse, of the policy files above it.